A call that writes a file and a second call that depends on that write having finished are poor candidates for running at the same moment. The first has a side effect, and the pair has an ordering requirement. Tools that share state raise a similar concern. When a Claude API turn returns calls like these through parallel tool use, where one response carries multiple tool calls, sequential execution might be the better choice.